Auto, the model router in unified Claude (beta, Enterprise plan), doesn't combine with Efficient mode. Members with a role that has Efficient mode on don't get Auto. The two also can't both be on for the whole organization. To make Auto available, turn Efficient mode off and save that change first.